**Watching, pausing, resuming and saving workflows in Claude Code**

To follow a workflow's progress in Claude Code, pause it, resume it or save it, you use the workflow progress view. Workflows that have completed are included there along with those still running. You reach this view by typing `/workflows` at the start of a message in your session.